Claude Opus 5.6's prefix check runs whenever a request returns a thinking block to the Claude API. The prefix is everything ahead of that block: the `system` prompt, the `tools`, and the earlier messages. The API confirms that none of these has changed. SDK spellings differ: Ruby uses `system_`, while C# and Go use `System` and `Tools`. Because each thinking block is tied to what preceded it, a conversation on this model has to be append-only, growing at the end while earlier content stays as it was.